**Grouping the pieces of one Claude response in the Agent SDK**

When Claude writes some text and then calls a tool, the Claude Agent SDK delivers two separate objects, one with the text block alone and one with the tool call alone. This happens because Claude Code emits an `AssistantMessage` whenever a non-empty content block finishes. To recognize that both belong to the same response, compare their message IDs, which match. Python exposes the ID as `message.message_id`, while TypeScript nests it as `message.message.id`.